Halfway through a long automation run, Kwame wants his agent to stop using a ticketing integration without restarting the session. His app uses Claude's TypeScript Agent SDK, and the integration is an MCP (Model Context Protocol) server that supplies tools to Claude.

The `Query` object's `toggleMcpServer()` method fits: disabling a server disconnects it and removes its tools from the session. For some servers, the result depends on the Claude Code version:

- For a stdio, SSE, or HTTP server added mid-session with `setMcpServers()`, removing its tools requires Claude Code v2.1.285 or later.
- For an in-process server created with `createSdkMcpServer()`, whether passed in `mcpServers` or with `setMcpServers()`, disconnecting it and removing its tools requires Claude Code v2.1.286 or later.

The SDK version tracks the bundled Claude Code version, so Kwame needs an SDK release with the same patch number or later.